**Moved credential stores and srt's Windows profile grant**

The Windows (alpha) profile grant of the Anthropic Sandbox Runtime protects each tool's credential store at its default location, and also follows certain variables when the user's environment moves a store elsewhere inside the profile. They are `CARGO_HOME` (its `credentials` and `credentials.toml`), `GRADLE_USER_HOME` (its `enterprise\keys.properties` and `develocity\keys.properties`), `GNUPGHOME`, `DOCKER_CONFIG`, `AZURE_CONFIG_DIR`, `GH_CONFIG_DIR`, `AWS_SHARED_CREDENTIALS_FILE`, `AWS_CONFIG_FILE`, `NETRC`, and each file in `KUBECONFIG`. Other variables that relocate a credential store are ignored; such a location has to be added with `--exclude`.